**Marking which conversation a traced Messages call belongs to (Java)**

When one Anthropic Java SDK client serves several conversations, the conversation ID for OpenTelemetry tracing is supplied call by call. It travels outside `params`, in a separate options object handed to the Messages API method. Two builders produce that object: the inner one, `OpenTelemetryRequestOptions.builder()`, sets the ID, and the outer one, `RequestOptions.builder()`, holds the result.

```java
var requestOptions = RequestOptions.builder()
    .openTelemetry(OpenTelemetryRequestOptions.builder().conversationId("conv_42").build())
    .build();
var message = client.messages().create(params, requestOptions);
```